An engineer on a real-estate listing writer already has a template for Claude login, and now needs a second control for customers connecting their Claude organization on the payments page. He asks whether that calls for a new component. It does not. In Claude Platform OAuth (beta), the sample HTML for the Linked billing button matches the sign-in button's in markup and logo, and differs only in the `href` and the words. With path data shortened, it reads:

```html
<a class="claude-button" href="/claude/billing/link">
  <svg xmlns="http://www.w3.org/2000/svg" viewBox="0 0 24 24" width="20" height="20" aria-hidden="true">
    <path fill="#D97757" d="..."/>
  </svg>
  Link your Claude organization
</a>
```

His template can take the link and label as two inputs. Sign-in passes `/auth/claude` and "Sign in with Claude". Linked billing passes `/claude/billing/link`, the sample back-end route that starts the approval, and "Link your Claude organization".